**Can I allowlist and blocklist on the same web tool in Managed Agents?**

No. A single `web_search` or `web_fetch` entry in the Claude Managed Agents toolset `configs` may carry `allowed_domains` or `blocked_domains`, but never the pair. Sending both gets a 400 `invalid_request_error` whose message includes `Only one of allowed_domains or blocked_domains may be set.`

The limit is per entry, so the two tools can use different kinds of list. This Python `configs` value is valid:

```python
configs = [
    {"name": "web_search", "allowed_domains": ["docs.example.com", "arxiv.org"]},
    {"name": "web_fetch", "blocked_domains": ["ads.example.com"]},
]
```

Pick `allowed_domains` when the tool should reach only the named hosts, and `blocked_domains` when it should never reach the named hosts.